**Q: So I turned on compaction and a content block showed up that my loop had never seen before. My code only copies text and tool calls into history. What is this thing, and should I keep it?**

Keep it. Compaction distills a long conversation into a summary, and when it fires, the Claude API response content includes a block of type `compaction`. Its `content` is the summary that replaces the prior turns. The Python agent loop in the Claude Cookbook context engineering notebook adds it to the assistant message along with the other blocks:

```python
for block in response.content:
    if block.type == "compaction":
        serialized.append({"type": "compaction", "content": block.content})
    # text, tool_use and thinking blocks are also appended

messages.append({"role": "assistant", "content": serialized})
```

The same check lets the loop log a compaction event for that turn.